A junior attorney at a medical device distributor is handed a letter citing three cases and a statute. He hopes his assistant will confirm whether those authorities still hold up so that he can skip checking them.

The `demand-received` skill, which triages inbound demand letters in the litigation-legal plugin of Anthropic's claude-for-legal repository, does not validate cited law. It flags each citation for the user to verify in one of two ways: run it through a citator to confirm it is good law, or check it with outside counsel. In the triage document, cited authorities carry this inline flag:

```
[SME VERIFY: applicability / currency / jurisdiction]
```

The skill gives its reason directly: "Inventing legal analysis on inbound demands is malpractice exposure." The attorney's next step is to take the flagged cases and statute to a citator or to the company's outside firm.